**Decision guide: where to look for a Claude administration task**

Admin tasks for Claude concern who can use the organization, what members can do, what it spends, or what happens to its data. Before acting on any of them, settle the organization type, because that determines which admin material is relevant.

| If the task mentions | The organization is | Manage it at |
|---|---|---|
| Building with the Claude API, service accounts (identities for programs), Developer API keys, or workspaces | Claude Console | platform.claude.com/settings/organization |
| Claude apps such as claude.ai, chats, or projects | Claude Enterprise | claude.ai/admin-settings |

Members and files do not settle the question, since both types have them. An Enterprise organization holds its files alongside chats and projects, while a Console organization keeps files, batches, and limits inside workspaces.

Then pick the destination by goal:

- **See what a Console organization uses:** open the Usage page, platform.claude.com/spending/api-usage.
- **See what a Console organization spends:** open the Cost page, platform.claude.com/spending/cost.
- **See how people use Claude in an Enterprise organization:** open the Analytics dashboard, claude.ai/analytics.
- **Give one team or environment separate limits or membership in a Console organization:** add a workspace. Every Console organization has a default workspace, and each added workspace can have its own members, spend limits, and rate limits.